Tasks where engineers "can relatively easily sniff-check on correctness," along with low-stakes jobs like a quick bug-hunting script, were the ones they historically tended to give to AI. Conceptually hard or design-dependent work was more often kept by the engineer or done together with AI rather than handed off entirely. As models get better, these habits are changing fast, according to Anthropic's 2026 Agentic Coding Trends Report, which records the pattern.